**Suppose Claude finds a real bug in `setup.sh` or the bot code while running `/cwc-fix` in Agent Battle. Will it patch the file?**

Its instructions say not to. Citing workshop rules, the `cwc-fix` command in anthropics/cwc-workshops puts five paths off limits for editing: `bot/`, `harness/`, `event/`, `setup.sh` and `host.sh`. When Claude comes across an actual bug in any of them, it is told to describe the bug instead of changing the code, so that the workshop facilitator can fix it upstream.